**Worked example: counting keys, logs, and state files for three child organizations**

Suppose a parent organization has three child organizations, North, South, and West, all enrolled in Access Transparency. It wants to check their transparency logs, the beta, append-only records of Access Transparency events served by the Compliance API. The tool is `axt-verify`, the open-source verifier that Anthropic publishes at https://github.com/anthropics/axt-verify. What does the setup need?

| Item | Count for the three children |
|---|---|
| API keys | 1 |
| Logs | 3 |
| Origins | 3 |
| Saved checkpoints | 3 |
| Verifications, each with its own state | 3 |

*One key.* The parent organization's key reaches any enrolled child's log, and the `organization_id` parameter selects which one. `axt-verify` needs a key in `ANTHROPIC_COMPLIANCE_ACCESS_KEY`.

*Three logs.* Sharing a key does not merge anything. North's log has the origin `axt.anthropic.com/` followed by North's organization UUID, and South and West have theirs. A checkpoint, the signed statement that commits to a log's entries so far, belongs to one log, so each child has a saved checkpoint of its own.

*Three verifications.* The parent verifies North, South, and West separately, giving each its own `--org` value and its own `--state` file. A state file that belongs to another origin ends the run with exit status `2`, a usage or configuration error.

Exported events follow the same split. If one export mixes all three children and `axt-verify events FILE` runs with North's UUID in `--org`, every South and West event fails, because its `organization_uuid` does not match. Divide the export by organization first, then verify each part with the matching `--org`.